**Q: I assumed Windsor.ai for Local Business ships one skill per social network, including TikTok and YouTube. True?**

Not quite. The Windsor.ai for Local Business plugin for Claude includes six skills, and none is named for TikTok or YouTube. Four are tied to a platform: `facebook-organic`, `google-business-profile`, `instagram` and `linkedin-pages`. The other two are tied to a task: `local-business-get-started`, for setup, and `local-business-insights`, for reporting on local businesses and multi-location brands. TikTok and YouTube do appear elsewhere in the plugin, in the `/comment-inbox`, `/publish-post` and `/social-report` commands, so the plugin works with them even though the six skills do not include one named for either.